Mei maintains a repository with forty small services and wants each one checked for the same outdated pattern. So far she has asked Claude Code to hand off the services one at a time, then stitched the separate answers together herself.

Dynamic workflows match this job. A dynamic workflow in Claude Code runs many subagents from one script and returns one result. A subagent is a helper that runs its own loop in an isolated context, apart from the main session.

Claude writes the script, so Mei doesn't have to author it. The difference from her current habit is scale and output: a single subagent offloads one task and returns a summary, while a dynamic workflow drives many of them and gives back one result. The dynamic workflows guide has the setup instructions, examples and configuration options.